The Claude Opus 5.6 migration checklist is what Anthropic told developers to work through before moving from Claude Opus 5.5 to Claude Opus 5.6 (`claude-opus-5-6`). The reason, given on December 21, 2026, was that code written for Claude Opus 5.5 can break on the newer model. Anthropic's example was code that edits a conversation's system prompt, its tools, or its earlier messages. That example illustrates the risk and was not presented as a full list, so the checklist comes first and the switch second.